A festival's marketing lead keeps correcting the same tiny slips in dozens of partner posts and cannot explain why review eats her whole week. Nicole Judson, Influencer Marketing Manager at Miro, diagnosed a similar problem in Anthropic's Q&A about Claude Cowork. For Miro's global event series she managed nearly 90 influencers across three events, and the goal was to have all influencer content live within 48 hours. The errors she caught were often small: capitalize "Sidekicks," or use "Canvas 26" rather than "2026 Miro Canvas" to name the event. Multiplied across nearly 90 creators in a compressed timeline, she said, they consumed an enormous amount of time on things that don't require creative judgment. That specific bottleneck was the work she turned to Claude Cowork to handle.